**Workload Identity Federation for CI and servers**

Workload Identity Federation is the authentication option to set up when code that calls the Claude API runs in CI (continuous integration) or on a server with an identity provider. In those environments it takes the place of signing in with `ant`, the Claude command-line tool. CLI sign-in through `ant auth login` is the recommendation for a different case, local development.